At an architecture firm, the IT lead wants two design teams to use different AWS roles when they work with Claude in PowerPoint, while everything else stays shared. She wonders which value wins when a setting exists in two places.

The Claude Office add-in reads per-user extension attributes first and falls back to the parameters in its manifest, the XML file deployed to the organization. A role stored on a user therefore takes precedence over the one in the manifest.

On Anthropic's Entra app, which is the default when `graph_client_id` is unset, extension attributes carry only eight connection keys: gateway URL and token, Bedrock role and region, GCP project and region, and Google OAuth client ID and secret. Her Bedrock role is on that list, so attributes will do. Anything else that varies per user needs a bootstrap endpoint, an HTTPS service the organization builds.